A designer at a fitness-coaching business has a refreshed icon and wants it on the company's Claude integration, but she's nervous that picking a file will alter things instantly. The integration is a live Linked billing app in Claude Platform OAuth (beta), through which customers' organizations pay for requests billed to them, and the logo flow includes a confirmation.

An Admin uploads the new logo, or removes the existing one, on the app's **Appearance** tab in the Claude Console. A dialog box then opens. Clicking **Send to review** makes the change, while canceling leaves the current logo exactly as it was.

Confirming has a cost: a logo change on a live app limits new connections to test users until Anthropic approves it. Organizations with invoiced billing are the exception, since no change starts a review for them.